The on-call assistant at a game studio tells an engineer that it couldn't fetch the crash logs. The engineer checks the log service and sees that the service answered the request with a large file. Why did the assistant report a failure when the data was sent?

This assistant is an agent on self-hosted Claude Managed Agents, and its log tool comes from a Model Context Protocol (MCP) server, a server that gives agents tools for other systems. When an MCP tool response is over 8 MiB, the self-hosted server refuses it, and the model reads an error instead of the tool's result. The log lines never reached the model.

The engineer should compare the response size with 8 MiB. If it is larger, the log tool can filter by time range or by game build before it replies.